A Priority Tier commitment on the Claude API is an organization's reserved allotment of prioritized capacity, under which its requests are placed ahead of all other requests. The commitment has four parts: a number of input tokens per minute, a number of output tokens per minute, a commitment duration, and a specific model version. Service tiers are a legacy feature, and Priority Tier commitments are no longer sold. An organization that already holds one can keep using Priority Tier through its contract end date.